Identifying tools and commands is the step of the enterprise review checklist in which a reviewer lists everything an Agent Skill instructs Claude to run. The list includes all bash commands, file operations and tool references. The step also asks the reviewer to look at how these entries combine, and in particular to consider the risk when a Skill uses file-read tools and network tools together.